`rolling_truncation`, `tail_kept` and `compaction_summary` are three breaks of the Claude API's preserved-thinking prefix check, which requires the conversation before a replayed `thinking` block to be unchanged. All three come from shrinking history on the client. `rolling_truncation` (kind `blocks_removed`) drops the oldest turns whole, and the `prefix_diff.py` script shows `messages[0..k] removed`. `tail_kept` (also `blocks_removed`) removes a run of older turns while keeping the first message and newest turns, shown as `messages[i..j] removed` with `messages[0]` intact. `compaction_summary` (`blocks_replaced`) puts a shorter summary in place of older turns, leaving the tail intact, shown as `messages[i..j] replaced by 1 message(s)`.